The `/ramp` skill in the legal-clinic plugin of Anthropic's claude-for-legal repository does not teach substantive law. It is a semester onboarding walkthrough for law school clinic students, and it describes its treatment of practice areas as "orientation, not a doctrinal course." That orientation covers matters such as what the clinic handles, what it doesn't, and where to refer an out-of-scope issue.